Before touching any code, Tomás, the tech lead on a property-management app, wants to sketch on a whiteboard how his team could get Claude to request several functions in one go. He needs to know which parts Claude handles and which parts his server handles.

The batch tool pattern from the Claude Academy course "Claude with Google Cloud's Vertex AI" splits the work into four steps. A batch tool is a tool that accepts a list of other tool calls.

1. The team defines a batch tool schema, which tells Claude it can run multiple other tools in parallel.
2. Claude calls the batch tool with a list of tool invocations, in place of calling those tools directly.
3. The team's code processes the list and executes every call.
4. The code returns the combined results to Claude.

Only the second step belongs to Claude. The others are the developers' job.